Some Admin API calls on Claude Platform come from a pipeline with no person at the keyboard, and some of them need an `org:admin` access token: the service-account, federation-issuer and federation-rule endpoints accept nothing else. The `ant auth login` command is an interactive sign-in, so it isn't the route for CI or similar workloads. Mint the token for them with Workload Identity Federation (WIF).